A property management firm has moved its Claude integration onto a new credential and wants to clean up the leaked one. The engineer hesitates, unsure whether some pod still reads the old value.

For a Claude Enterprise MCP tunnel on Helm where you store the connect token yourself, this command prints the connect token Secret that each pod reads:

```bash
kubectl -n mcp-tunnel get pods -l app.kubernetes.io/instance=mcp-tunnel,app.kubernetes.io/component=gateway \
  -o jsonpath='{..env[?(@.name=="TUNNEL_TOKEN")].valueFrom.secretKeyRef.name}'
```

The engineer continues only when the output contains the new Secret's name and no other. At that point the old Secret, whose name was recorded from `tunnel.connectTokenSecret` before the switch, gets deleted. The Secret called `mcp-tunnel` stays in place. If the install goes by another install name, that name replaces `mcp-tunnel` throughout, including in the command.